# How to make a fast call to Claude Haiku 5.5 with the Python SDK

Picking the right model is among the most direct ways to shorten the wait for a Claude API response. Anthropic's models vary in capability and performance, so the choice should match the speed and output quality that the application needs. When speed is critical, Claude Haiku 5.5 gives the fastest response times and still maintains high intelligence.

1. Create a client with `anthropic.Anthropic()`.
2. Set `model` to `claude-haiku-5-5`, the ID of Claude Haiku 5.5.
3. Pass `output_config={"effort": "low"}`. Effort is the main control for speed and cost on Claude Haiku 5.5, and `low` is both its cheapest and its fastest level.
4. Give `max_tokens` a value that leaves room for thinking. This call uses 1024, even though the answer is short.
5. State the length limit in sentences, as the prompt below does.
6. Read the answer from the first content block whose type is `text`.

```python
import anthropic

client = anthropic.Anthropic()

message = client.messages.create(
    model="claude-haiku-5-5",
    max_tokens=1024,
    output_config={"effort": "low"},
    messages=[
        {
            "role": "user",
            "content": "Summarize this customer feedback in 2 sentences: [feedback text]",
        }
    ],
)
print(next(block.text for block in message.content if block.type == "text"))
```

The prompt says "in 2 sentences" for a reason. Large language models count tokens instead of words, so a limit given in sentences or paragraphs works better than an exact word count or a word ceiling. If responses still run long, ask Claude directly to be concise or to reduce its verbosity.